**Q: I'm a new admin for Claude for Government. Where do I control things like web search, connectors and whether Claude can run commands? I assumed each product had its own page for that.**

They sit together in one place. Open the **Config** page in the Claude for Government admin portal and choose the **Integrations** category in that page's sidebar. It holds the tool and connector cards and the related settings for connectors, plugins, and the tools Claude can use. That includes **Web search**, **Web fetch**, **Shell commands**, the approval switches for each of those tools, and the permission modes (**Bypass-permissions mode** and **Auto mode**). Tenant administrators and organization owners manage these settings, and each one lists the products it applies to.